Upgrading to Claude Opus 4.8 was the move Anthropic advised for applications whose older Opus calls stopped working in mid-June 2026. The failures were total, with all Claude API requests to the affected model returning an error. The cause was a retirement dated June 15, 2026, and the model withdrawn was Claude Opus 4. Any code or configuration still containing the ID `claude-opus-4-20250514` needed to switch to another model.